Samuel, a marine microbiologist, asked an AI how to improve his sampling protocol and received advice that could have applied to any lab. His impulse is to paste in everything he has and try again.

The Claude Academy course AI Fluency for Scientists (beta) covers both the symptom and the impulse. It notes that AIs tend to give generic answers unless they have context about your work, and its part called "Give AI the context and goals it needs" shows what an AI needs to know and how to make that context persist between sessions. The course also advises some preparation first. Before giving an AI your work, develop a plan for how you will collaborate with it, and set rules for what data you are comfortable sharing. Samuel would do that planning in "Lay the groundwork."